`user` is the role required for the first entry in the Claude API `messages` list. A conversation history can go on to include `assistant` messages, but it has to open with a user message. The Anthropic Python SDK request below follows that rule.

```python
response = client.messages.create(
    model="claude-opus-5-6",
    max_tokens=1024,
    messages=[
        {"role": "user", "content": "Hello"},  # first message must be user
        {"role": "assistant", "content": "Hi there."},
        {"role": "user", "content": "What is 27 * 453?"},
    ],
)
```